Your webhook server for Claude Managed Agents (beta) is migrating to a different hostname. Leaving a redirect at the former address won't work, since the first `3xx` response gets the endpoint disabled. Create another endpoint instead, enter the new URL, select the event types that the old one received, and delete the old one afterward. One configuration step remains. Each endpoint has its own signing secret, which the SDK uses to verify deliveries, so the new secret has to go into `ANTHROPIC_WEBHOOK_SIGNING_KEY`.